Hundreds of marketers at HubSpot, spread across very different jobs, carry a real administrative burden, and the Marketing team wants that busywork removed so people can concentrate on marketing itself. The capability that addresses this, as HubSpot's Director of AI Transformation Chloe Tambe told a Claude customer Q&A, is scheduling and running tasks even while people are offline. Tambe named that automation as the appeal of Claude Cowork for the team.